Should a freelance developer stuff every instruction and document into one long prompt, or split the job into several short steps? Chase Adams, VP of AI Engineering at Rocket Money, chose splitting for Rowan, the company's financial assistant. He told Anthropic that everything in Rowan is single-responsibility, meaning each component does one job. He would rather have five back-to-back calls with small context than one call with a huge context, and his stated reason is recency and primacy effects. His view, given while describing a system that uses Haiku 4.5 for classification, Sonnet 5 for most subagents and Opus for financial tasks needing real reasoning, is: "With the least context, Claude tends to get the most things right." Following his approach, the developer would break the job into narrow calls and give each one a small context.